Can thinking be switched off for a simple request to Claude Fable 5.2 or Claude Mythos 5.2? It can't, since these two Claude API models keep adaptive thinking always on. What a developer can change is the depth of that thinking, the amount of reasoning the model puts into a request. The setting that governs depth on both models is the effort parameter.